**I'm about to try the Eval-Driven Agent Development workshop from Anthropic's cwc-workshops repo. My laptop has Node 20 and OrbStack. Am I good to go?**

Not yet. OrbStack is fine, since the workshop accepts any recent Docker and lists both Docker Desktop and OrbStack, but Node.js has to be version 22 or higher. You can get it from nodejs.org or with `brew install node`. Two more things are required: the `ant` CLI at version 1.6.0 or higher, and an Anthropic API key, which you get at platform.claude.com/settings/keys. These commands check the install:

```bash
node --version    # should be v22.x or higher
ant --version
docker ps         # should not error
```